A contract-review assistant places cache markers on individual messages by hand. Its old code shifted the marker forward each turn by editing earlier messages. After moving to server-held conversations, the developer finds no way to do that edit.

With message threads (Claude Messages API beta, header `message-threads-2026-08-12`), a `cache_control` breakpoint stays put once sent; it can't be moved or removed.

The place for cleanup is a replay, when the app sends its own copy of the full conversation in a new request with `"thread": {"type": "create"}`. That copy may hold breakpoints from many turns, while a request with `thread` allows at most 4. Before replaying, strip `cache_control` from earlier messages and keep one on the last block. Alternatively, a top-level `cache_control` on every request makes the API mark each request's last cacheable block.